**Checking on a running MCP task**

To learn whether a Task is finished or waiting for input, an MCP (Model Context Protocol) client reads the `status` field of a result like this one from SEP-2322, the Multi Round-Trip Requests proposal dated 2026-02-03:

```json
{
  "id": 5,
  "jsonrpc": "2.0",
  "result": {
    "taskId": "echo_dc792e24-01b5-4c0a-abcb-0559848ca3c5",
    "status": "completed",
    "statusMessage": "Task has been completed successfully, call tasks/result",
    "createdAt": "2026-01-27T03:38:07.7534643Z",
    "lastUpdatedAt": "2026-01-27T03:38:08.1234567Z",
    "ttl": 60000,
    "pollInterval": 100
  }
}
```

Another value seen in the example is `input_required`. The request that produces this result, sent at intervals with the `taskId` in its params, is `tasks/get`. SEP-2322 captures the design as accepted, and subsequent changes live in the current specification.